**Q: We want an evaluator agent looping with a generator agent to enforce code style. More review can't hurt, right?**

It can, and code style is one of the cases Anthropic singles out. Its article "Common workflow patterns for AI agents—and when to use them" (March 5, 2026) says that when deterministic tools exist, such as linters for code style, you should use those instead of an evaluator-optimizer loop. It also advises skipping the pattern when first-attempt quality already meets your needs, since the iterations just burn tokens; for real-time applications that need immediate responses; for simple routine tasks like basic classification; when the criteria are too subjective for an AI evaluator to apply consistently; and when resource constraints outweigh the quality improvements.